A supplier past its due date with nothing received is different from one who refused in writing, so the first is marked `no response` and only the second, with a citation, `declined`. A draft merely shown is `drafted`, while one the buyer reports sending, on a date they give, is `sent`. A bid ingested at step 11 along with its source makes the supplier `responded`. When the buyer grants a new due date, the mark is `extended` and the old and new dates are both kept. These are the six supplier statuses of the Claude for Manufacturing supplier-quote-request skill.